A museum audio guide startup wants Claude to answer visitor questions about a sculpture acquired last month. The developer assumed the model would simply know the piece, and the answers came back vague.

The concept that explains this on the Claude API is the context window. It is all the text the model can reference when generating a response, including the response itself. It works as the model's "working memory," and it is a different thing from the large corpus of data the model was trained on. The curator's notes on the new sculpture become available for reference once they are inside that window, so the developer places them in the system prompt or in a message in `messages`. The answer Claude writes occupies the same window, so the notes and the reply share the available space.